**How to connect audio in the Zoom Video SDK Win32 sample**

The Zoom plugin in Anthropic's knowledge-work-plugins repository ships a "UI Integration Guide for Zoom Video SDK Windows". Its production quality review finds four issues in the native C++ sample, ZoomVideoSDK.Win32. These steps apply its recommendations, beginning with the only medium-severity one.

**Step 1: Stop connecting audio during join.** The sample sets `audioOption.connect = true` while joining a session (line 489), and the review warns that this may miss audio callbacks. The C++/CLI wrapper, the layer that lets C# code call the native SDK, has the same medium-severity problem at line 343 and takes the same fix.

```cpp
// BEFORE (current - problematic)
sessionContext.audioOption.connect = true;  // May miss audio callbacks

// AFTER (recommended)
sessionContext.audioOption.connect = false;
```

**Step 2: Start audio in `onSessionJoin`.** `CustomZoomDelegate` is the class that receives the SDK's callbacks. Once the session has been joined, connecting audio is safe, so the callback confirms that `m_pManager` is non-null, fetches the audio helper and starts audio.

```cpp
void CustomZoomDelegate::onSessionJoin() {
    if (m_pManager) {
        // Now safe to connect audio
        IZoomVideoSDKAudioHelper* audioHelper = m_pManager->GetSDK()->getAudioHelper();
        audioHelper->startAudio();
    }
}
```

**Step 3: Clear the three low-severity items.**

- A global pointer at line 22 of `main.cpp` has no thread safety. Guard it with a mutex or make it thread-local.
- An arbitrary `Sleep(100)` follows initialization (lines 366-367). Replace it with a callback-based readiness check.
- `main.cpp` has no `WM_DESTROY` handler. Add one and put cleanup in it.